An operations manager at an advisory firm is asked by the partners a simple question: if the advisors bring in an AI helper, where would its information come from? Client information at the firm is spread over three systems, and the partners want to know whether a helper could draw on them.

The Financial Advisors plugin, listed on the Claude marketplace, names its inputs. It uses data from the advisor's custodian, from the CRM (customer relationship management system), and from planning platforms.

With that data, the plugin does five kinds of work. It prepares for client meetings, drafts follow-ups, reviews portfolios for rebalancing, builds estate and tax briefs, and runs compliance checks. The manager can therefore tell the partners that Financial Advisors draws on three kinds of platform, namely custodian, CRM and planning, to support those five tasks.